Block entries that cover port 443 in Claude Tag affect credentials differently depending on when the credential was added. A block entry is a Bundle rule that refuses Claude's requests to a host. Adding a new credential for that host returns `credential_host_restricted`. Credentials that already exist follow the order of precedence instead, which puts a channel's Bundles ahead of its workspace's and lets a block entry win at the same level. The Claude Tag API is in beta, for Claude Enterprise organizations only.